**Is there still a Notebook in Claude Science? I'd like to tweak a cell and rerun it.**

You can view the steps, but you can't tweak and rerun them there. The Notebook was a feature of the old Claude Science desktop app, which has closed. In Claude Science in Claude, the alternative is the book icon at the top of the chat: after Claude runs code, select it to see each step. That view doesn't let you edit code or run it. What you can do is download it for Jupyter, which is the route to take if you want the steps as a notebook outside the chat.